An engineer at a survey-software company opens the OAuth app's **Settings** tab in the Claude Console and can't find a way to try account creation through the connector. The row is absent, or it lacks **Test sign-in**.

For sign-up from your connector, part of the signing in with Claude Beta Service, check these causes:

* **Roles:** One Claude account needs both Console Admin and a claude.ai role that manages the listing. On Team or Enterprise plans, that means Owner or Primary owner. The claude.ai Admin role can't manage listings.
* **Listing:** It isn't published, isn't **Verified**, or has more than one server address.
* **Authentication:** The listing's **Authentication requirement** isn't **Always required**.
* **Forms:** The connector displays a form in Claude before it connects.

An engineer who is Admin in both places would hit the first cause.